**Put the replacement date on the calendar at setup time**

Self-run workers for a self-hosted Claude Managed Agents server hold a credential with a fixed life of 365 days, and it has to be replaced before that period runs out. It is also shown a single time, in the output of `cma-server-admin bootstrap`. Copy it to a secret manager right then, together with its ID (`etok_...`) and its expiry. The credential is the environment key, exported as `ANTHROPIC_ENVIRONMENT_KEY` with a value of the form `sk-ant-oat01-...`.